To tell which day a row of Claude Enterprise activity data covers, read its two RFC 3339 timestamps, each set to midnight UTC. A row that runs from `2026-01-15T00:00:00Z` to `2026-01-16T00:00:00Z` describes January 15, because the first instant belongs to the period and the second does not. In the Claude API's Get Activity Summaries response (`GET /v1/organizations/analytics/summaries`, which needs a `read:analytics` key), the inclusive boundary is named `starting_at` and the exclusive boundary `ending_at`.